**Q: I parse Claude's stream events myself. With resumption on, which blocks belong in `content`?**

Only the complete ones. Resumable Messages (Claude API beta, header `resumption-2026-10-08`) can pause a turn in the middle of a block. Stream each request as you would any long request and assemble the response from its events. When a block closes with `incomplete: true`, exclude it from `content`. The API replays that unfinished block when you resume, so it isn't yours to send back.

If you use an SDK, skip the manual assembly and read the final message. In Python, that is `stream.get_final_message()` on a `client.beta.messages.stream(...)` call. The final message carries the same fields as a non-streamed response, including `content`, `incomplete_content`, `stop_reason` and `stop_details`.